**What are the top-level fields of a Claude Tag Slack workspace response?**

*"Sketching a data model before I have API access. What does the JSON from Get Slack Workspace look like at the top level?"*

The documented 200 example for the Claude API's beta endpoint `GET /v1/organizations/claude_tag/slack_workspaces/{id}` has seven top-level fields: `id`, `created_at`, `settings`, `slack`, `sources`, `type` and `updated_at`.

`slack` is an object containing `workspace_id`, and `type` has the value `"slack_workspace"`. `settings` carries the workspace's settings, while `sources` names the level each value comes from. Here are the other five fields, with `settings` and `sources` omitted:

```json
{
  "id": "id",
  "created_at": "2019-12-27T18:11:19.117Z",
  "slack": {
    "workspace_id": "workspace_id"
  },
  "type": "slack_workspace",
  "updated_at": "2019-12-27T18:11:19.117Z"
}
```